**I figured a group is a group. Can't I use the Admin API to slip one contractor into a Claude Enterprise group that our identity provider syncs?**

No. A group with `source_type: "scim"` was provisioned by your identity provider, and that provider owns it. The Admin API lets you read such a group, but changing its membership returns 400, as does renaming or deleting it.

Groups with `source_type: "direct"` behave differently. These are the ones your enterprise created in claude.ai organization settings or through the API, and they support every group endpoint. Group `GET` calls need `read:rbac_groups`, while group `POST` and `DELETE` calls need `write:rbac_groups`. The 400 on a SCIM group comes from its ownership, so holding the write scope doesn't change it.